Two assumptions are unsafe in a server that returns verdicts to Anthropic: that prompt, tool call and file events will all arrive, and that every `type` value will be familiar. An organization may get only some event kinds, and an unknown value calls for graceful handling. Whichever event is sent, Anthropic holds on until an answer comes back or time runs out. In Inference hooks for Claude Enterprise, the events are called frames and the time limit is the verdict timeout.